**"Accepted" before anything has run**

*It bothers me to answer a webhook with success when my self-hosted Claude Managed Agents worker hasn't executed a single tool. Wouldn't it be more correct to await the queue processing, then respond?*

It would break. Draining means claiming queued work items and running each session's tool calls, and a session run lasts longer than the webhook delivery timeout permits. A handler that awaits the drain is still busy when that timeout passes. The response only acknowledges the `session.status_run_started` delivery.

Launch the drain so that it runs independently of the request:

- **Python:** `asyncio.create_task`
- **TypeScript:** a detached promise
- **Go:** a goroutine off `context.Background()`

Whichever language you use, the process has to stay up until that background drain completes.